Cutting off one outside person from a Claude artifact takes a Team or Enterprise Owner a few steps. The Published artifacts list in Organization settings > Artifacts marks the relevant items as Shared outside. From such an artifact's menu, "Manage outside access" shows who has been let in. Each person has a remove button next to them, and the Owner confirms through "Remove access" or "Remove invitation." Raising or lowering someone's access level isn't something an Owner can do in that view.